A browser action in the Claude beta Messages API can be invoked by the model itself or by a server tool working on the model's behalf. The tool use block for the call, for example `BetaBrowserLeftMouseDownToolUseBlock` or `BetaBrowserLeftClickDragToolUseBlock`, can say which of the two it was. That information sits in an optional field named `caller`, whose type is `BetaToolUseCaller`.